# Worked Example: A Zoom Meeting Page with No Build Tools

Suppose a developer maintains a plain JavaScript site, has no bundler, and wants visitors to see the standard Zoom interface. The Meeting SDK web reference in the Zoom plugin for Claude (anthropics/knowledge-work-plugins) leads to an answer in four moves.

**Pick the view.** The Zoom Meeting SDK for Web has Component View, whose flexible, embeddable UI components serve custom layouts and React/Vue integration, and Client View, a full-page meeting experience for quick integration with the standard Zoom UI. Client View fits this developer.

**Pick the approach.** Components (React + TypeScript + Vite, port 3000) is ruled out because it uses Component View. Local (React + Webpack + NPM, port 9999) gives Client View but is a traditional npm-based setup. That leaves CDN (vanilla JS + CDN, port 9999), the simple Client View approach with no build tools.

**Load the scripts.** The reference's example uses version 3.1.6. Five vendor libraries under `lib/vendor/` come first, and the SDK file comes last.

```html
<script src="https://source.zoom.us/3.1.6/lib/vendor/react.min.js"></script>
<script src="https://source.zoom.us/3.1.6/lib/vendor/react-dom.min.js"></script>
<script src="https://source.zoom.us/3.1.6/lib/vendor/redux.min.js"></script>
<script src="https://source.zoom.us/3.1.6/lib/vendor/redux-thunk.min.js"></script>
<script src="https://source.zoom.us/3.1.6/lib/vendor/lodash.min.js"></script>
<script src="https://source.zoom.us/3.1.6/zoom-meeting-3.1.6.min.js"></script>
```

**Add the backend.** Skipping build tools does not remove the server side, because the Meeting SDK requires a signature from an authentication backend. The developer runs Zoom's sample, entering the SDK credentials in `.env` before starting it.

```bash
git clone https://github.com/zoom/meetingsdk-auth-endpoint-sample --depth 1
cd meetingsdk-auth-endpoint-sample
cp .env.example .env
npm install && npm run start
```